The Claude API's `memory_20250818` tool, which lets an agent save notes in a persistent `/memories` directory, automatically injects a system prompt. That prompt establishes two things: a check-memory-first protocol and an assume-interruption mindset. Its wording includes "ALWAYS VIEW YOUR MEMORY DIRECTORY BEFORE DOING ANYTHING ELSE... Your context window might be reset at any moment". The injected text handles the basic mechanics of using memory. Shaping what the agent saves beyond those basics is left to the developer, for example through a system-prompt instruction about which topics to record.